What happens after an interruption depends on how a Claude Agent SDK task is orchestrated. One agent working alone starts the turn over, and a lead agent with subagents does the same. The approach that can pick up again is the dynamic workflow, a script executed by the Claude Code runtime. Its resumability comes with a condition: it holds within the same session. Python programs need `claude-agent-sdk` 0.2.90 or newer to launch one.